**I remember reading that self-hosting makes Managed Agents ZDR eligible. Is that the full rule for async tools?**

That is only part of it. The default status is that async tools in Claude Managed Agents (beta) are not eligible for zero data retention (ZDR). There is one exception, and it has two conditions together: the Managed Agents setup is self-hosted, and it falls under Legacy ZDR. Self-hosting alone doesn't match the exception as it is worded, and neither does Legacy ZDR without self-hosting.

Async tools let an agent keep working and respond to your messages while tool calls run. Sessions that use them are stateful resources, and their transcripts persist until you delete them. The exception concerns ZDR only. Managed Agents and all of its sub-features remain not eligible for HIPAA.